# Questions and answers on the finance plugin's variance-analysis skill

These answers cover the variance-analysis skill in the finance plugin of Anthropic's knowledge-work-plugins repository. The skill gives no financial advice, and qualified financial professionals should review its analyses before reporting.

**What does a variance narrative contain?**
It opens with a headline in the form "[Line Item]: [Favorable/Unfavorable] variance of $[amount] ([percentage]%) vs [comparison basis] for [period]". A Driver line follows, with 2-3 sentences that explain the business reason and quantify the contributing factors. The Outlook is One-time, Expected to continue, Improving or Deteriorating, and the Action is None required, Monitor, Investigate further or Update forecast.

**Which comparison basis works when the budget means little?**
For a new business line or a post-acquisition period, Actual vs Prior Period is the useful view; it serves trend analysis and sequential performance. Actual vs Prior Year handles year-over-year growth and seasonality-adjusted comparison, while Forecast vs Budget shows how expectations have shifted since planning and exposes planning accuracy issues.

**How is a waterfall presented without a charting tool?**
A waterfall traces the path from one value to another through its drivers. The skill instructs Claude to write it as text, placing the starting amount first, then each driver on its own [+] or [-] line with a signed amount, then the ending amount. A final line gives the net variance in dollars and percent with its label, as in `Net Variance: +$550K (+5.5% favorable)`.

**What do variance trends across the year suggest?**
Steadily favorable results may signal sandbagging, meaning a too-conservative budget, and steadily unfavorable ones may signal an aggressive budget or execution issues. A widening unfavorable gap indicates deteriorating performance or unrealistic targets. Narrowing variances are normal as forecast accuracy improves, and volatile ones indicate an unpredictable business or poor forecasting methodology.